MCP tunnels are a Claude feature, released as a research preview on May 19, 2026, that link Claude with MCP servers running inside an organization's private network. The connection does not require the organization to open inbound ports, and it does not expose the services to the public internet. The preview applies to API accounts, and access has to be requested.